**Seeing whether a Cowork tool call was permitted, and where the decision came from**

Each time Cowork settles whether a tool call is permitted, its OpenTelemetry export (Team and Enterprise plans) records the outcome and its origin. The outcome is `"accept"` or `"reject"`, stored in `decision`. The origin is stored in `source`, which can be `"user_permanent"`, `"user_temporary"`, `"user_abort"`, `"user_reject"`, `"hook"`, or `"config"`. Both attributes are found on the event named `tool_decision`.